**Verification in the `/new-sdk-app` Command**

The Agent SDK Development Plugin (`agent-sdk-dev`) in Anthropic's `anthropics/claude-plugins-official` repository includes `/new-sdk-app`, a command that instructs Claude to create and set up a new Claude Agent SDK application. Much of the command concerns quality control, and its checks come in layers.

The first layer is a standard for the code itself. Every code example Claude writes is supposed to be functional and to include proper error handling, and it is to use modern syntax and patterns that are compatible with the latest version of the Claude Agent SDK.

The second layer is a direct check of that code. In a TypeScript project, Claude is told to run the type checker and fix all type errors before finishing:

```bash
npx tsc --noEmit
```

In a Python project, Claude is told to verify that syntax and imports are correct. In both languages, the command states that the task is not to be considered complete until the code passes verification.

The third layer is a verifier agent, a separate agent that validates whether the application is properly configured and ready for use. Claude launches it after all files are created and dependencies are installed. TypeScript projects go to `agent-sdk-verifier-ts`, and Python projects go to `agent-sdk-verifier-py`. According to the command, the verifier checks four things: SDK usage, configuration, functionality and adherence to official documentation. The agent produces a verification report, and Claude is instructed to review that report and address any issues it contains.